**Interface elements in Claude Code mods**

Elements are the pieces from which a Claude Code mod draws its interface. Some are basic: text, boxes, buttons and fields. A few others format content for the mod, covering Markdown, code and diffs. In a mod's JavaScript, an element is written as a call that takes an object of props, and one element can hold others nested inside it. Here a `Box` element contains a single `Text` element:

```javascript
Box({
  flexDirection: 'column',
  children: [Text({ children: ['Plain text'] })],
})
```